**New here. Claude Code showed a dialog at launch asking if I want fullscreen. What happens if I say yes, and will it keep nagging if I don't?**

That dialog can appear when you start in the classic renderer without a saved `tui` setting. Accepting relaunches Claude Code just as `/tui fullscreen` would, carrying the same session state into fullscreen rendering (a research preview). The setting gets saved once the relaunched session has started successfully. It won't nag for long: pick **Not now** and Claude Code doesn't offer again on that machine. It also quits asking after the dialog has appeared on three launches, whether you answered or not. You can run `/tui fullscreen` later if you change your mind.